**Q: Anthropic Terraform provider, agent resource: which approval modes exist for the edit, glob, grep and read tools, and what goes inside them?**

There are three, and the schema lists nothing inside any of them. On `anthropic_beta_agent`, the resource for a Claude Managed Agents agent, the `edit`, `glob`, `grep` and `read` tools of `agent_toolset_20260401` each have a `permission_policy`, the setting that controls whether tool calls are auto-approved or require confirmation. That policy offers three optional nested attributes: `always_allow`, `always_ask` and `auto`. Because none of the three has listed fields, each is written as an empty object.

```terraform
tools = [{
  agent_toolset_20260401 = {
    configs = [
      { edit = { permission_policy = { always_ask = {} } } },
      { glob = { permission_policy = { always_allow = {} } } },
      { read = { permission_policy = { auto = {} } } },
    ]
  }
}]
```